How current is the Rystad Energy material that Claude draws on? A user can judge this from the time at which Rystad's analytics library was last synced. That information is reported by Ask Analytics, the connector through which Claude searches the library's research reports, market insights, data commentary and forecasts.